`SSL_CERT_FILE` on Docker Compose and `server.trustedCA.configMapName` on Kubernetes point to where self-hosted Claude Managed Agents already keeps trusted certificates, when they are set. To trust your own certificate authority in that case, add its certificate to the existing location: the file that `SSL_CERT_FILE` in `.env` names, or `ca.pem` in the named ConfigMap, since other connections can use that `ca.pem`. Restart the server after the change.